"Can we book two hours of downtime on Sunday to check the database copy?" The request comes from an engineer at a wedding-seating planner whose agents run on self-hosted Claude Managed Agents.

No downtime is needed. To test a backup of self-hosted Claude Managed Agents, you load it into a second database and then delete that database, while the live deployment keeps running. The pass condition is simple: the backup loads with no error.

The test ends at the load. Don't start a server on the second database to see whether it works. That server would run the backup's unfinished turns again, and it would call your inference provider and your MCP servers. If the deployment uses the Files API, the server could also delete your stored files.